A ticket titled "ask Anthropic for more headroom" sat on the board of a résumé-polishing service in July 2025. The service drafted with Claude Sonnet 4 and did final passes with Claude Opus 4, both through the Claude API, and its account had standard usage tier 2 rate limits.

Before anyone picked up the ticket, Anthropic raised rate limits, the caps on how much API capacity an account can use, for both models. The increase for Claude Sonnet 4 on the Claude API came on July 17, 2025, and the increase for Claude Opus 4 on the Claude API followed on July 24, 2025. For customers with usage tier 1–4 rate limits, each change applied immediately to the account with no action needed. The tier 2 team received both increases without filing anything.